**MCP connector and message threads: matching availability**

The MCP connector and message threads are both Claude betas, and they appear on the same three platforms: the Claude API, Claude Platform on AWS and Microsoft Foundry. Amazon Bedrock and Vertex AI support neither one. The beta value for threads is `message-threads-2026-08-12`. One thread combination is narrower than the feature itself: using server-side `fallbacks` with a thread is documented for the Claude API only.